# Self-test: operating scheduled deployments

These exercises cover scheduled deployments, the Claude Managed Agents feature that starts agent sessions on a cron schedule. Try each one before reading its answer.

**1. Which header do requests need, and where does the feature run?**

The beta header is `managed-agents-2026-04-01`. Scheduled deployments are in beta on every model and are offered on the Claude API, Claude Platform on AWS, and Claude Models on Google Cloud (Anthropic managed).

**2. Nobody paused a deployment, yet it is paused and `paused_reason.error.type` is `agent_archived_error`. What happened?**

The agent references a subagent that was archived. The trigger could not create a session, recorded a failed run, and paused the deployment; the field mirrors that run's `error.type`. Other unrecoverable session-creation errors, an archived environment or vault for example, also produce a failed run and a pause.

**3. Put the repair for exercise 2 in order: (a) unpause, (b) update the agent, (c) update the deployment.**

The order is b, c, a. Remove or replace the archived subagent in the agent. Then update the deployment with the same agent ID in `agent`, which moves it to the latest version. Unpause last. Moving off a retiring or retired model follows the same sequence, with the agent changes for that model as the first step and the unpause needed only if the deployment is paused.

**4. True or false: scheduled deployments qualify for zero data retention (ZDR) and HIPAA.**

False. Managed Agents is not ZDR-eligible, apart from self-hosted Managed Agents under Legacy ZDR; sessions are stateful, and transcripts remain until deleted. No Managed Agents sub-feature is HIPAA-eligible. The endpoints concerned are `/v1/agents`, `/v1/sessions` and `/v1/environments`.